# Video capture and share capture compared in the Zoom Meeting SDK

A developer who has already captured raw video with the Zoom Meeting SDK can reuse the same pattern for screen shares. According to the Windows guide in the partner-built Zoom plugin of anthropics/knowledge-work-plugins, both kinds of capture are built on `IZoomSDKRenderer`, which subscribes to a user's stream, and `IZoomSDKRendererDelegate`, which the app implements in order to receive frames. The differences lie elsewhere.

| Aspect | Video capture | Share capture |
|---|---|---|
| Data type | `RAW_DATA_TYPE_VIDEO` | `RAW_DATA_TYPE_SHARE` |
| Origin of frames | Webcam | Screen, window or app |
| Resolution | Fixed camera resolution | Dynamic (window size) |
| Frame rate | Consistent (30fps) | Variable (content-dependent) |
| User list | Participants controller | Share controller |

The two data types are the only members of the `RawDataType` enum. `RAW_DATA_TYPE_VIDEO` is assigned 0 and stands for video frames; `RAW_DATA_TYPE_SHARE` stands for screen share frames and is the value passed in `subscribe(userId, RAW_DATA_TYPE_SHARE)`.

On size and pace, a share is less predictable than a camera. Resizing a shared window can change the resolution while capture is running. The frame rate depends on what is being shown, and the guide describes it as typically lower than that of video.

Finding the user to subscribe to also works differently. Video code consults the participants controller. Share code asks the share controller, and its `GetViewableSharingUserList()` method is the guide's answer to meetings with multiple sharers, because it returns every user who is sharing.